Some requests from a long-form interactive fiction app show up in its traces only as steps recorded by the app itself, with nothing from the server beneath them. The developer still wants those Claude Messages API requests in the token tally.

The Anthropic SDK's OpenTelemetry spans, each one a step in a trace, carry the needed figures. The developer sums `gen_ai.usage.input_tokens` and `gen_ai.usage.output_tokens` on `anthropic.messages.create` spans with the kind `CLIENT`, but only for requests that have no API spans. A request that does have API spans is counted from those, since its tokens can be on several spans.

If the API compacts a request's context, the same client span's `anthropic.usage.compaction.input_tokens` and `anthropic.usage.compaction.output_tokens` must also be added.